**Can I send my CI's JWT straight to the federation admin endpoints with curl?**

*Minimal runner image, no SDK, no CLI. I have the JWT and a rule already.*

Not directly. The Workload Identity Federation (WIF) endpoints of the Claude Admin API expect an OAuth bearer token with the `org:admin` scope, and with curl nothing obtains it for you. Your workload first exchanges its JWT for a short-lived `org:admin` bearer token, using the same token exchange as any other federated workload. It then sends that token in the `authorization: Bearer` header, along with the API version header, on requests under `https://api.anthropic.com/v1/organizations/`. Workloads built on the Anthropic SDK or the `ant` CLI skip this step, because those clients perform the exchange themselves.